**Claude API and claude.ai upload size limits (July 2024 reference answer)**

The Claude API and the claude.ai interface had different upload file size limits in the reference answer used by the Claude Cookbook guide on retrieval augmented generation, published July 2, 2024. For uploads through the API the limit was 5MB, and for uploads on claude.ai it was 10MB. These figures came from the Claude documentation of that time, which served as the guide's knowledge base, so they describe the limits as they were documented then.